**A coworker told me the SurveyMonkey plugin for Claude only comes with a handful of tools, maybe five or six. Is that right?**

No, the count is higher. The Claude marketplace listing for the SurveyMonkey plugin shows 20 tools, meaning named operations available through the plugin. In the listing's order they are:

```
add_page
add_question
create_survey
create_weblink_collector
delete_question
edit_question
generate_survey_plan
get_page
get_pages
get_question
get_question_types
get_questions
get_response_count
get_responses
get_server_info
get_survey
reorder_questions
search_surveys
update_survey
get_response_summary
```

Ten of the 20 names begin with `get_`. The other ten are two `add_` tools, two `create_` tools, and one each starting with `delete_`, `edit_`, `generate_`, `reorder_`, `search_` and `update_`.